While connecting a contract-search tool on Azure to Claude, a developer copied a Microsoft login URL from another project's settings. Now each token exchange is denied, although the tenant ID in the URL is correct.

In Workload Identity Federation with Microsoft Entra ID, Anthropic stores a federation issuer record, and its `issuer_url` must match the `iss` claim of the presented token exactly. That claim depends on the token version:

- v2.0 tokens carry `https://login.microsoftonline.com/<TENANT_ID>/v2.0`.
- v1.0 tokens carry `https://sts.windows.net/<TENANT_ID>/`.

The developer should decode a token and register the URL just as `iss` shows it. The signing-key setting can stay the same: both URLs share one JWKS (the issuer's key set), so discovery mode, `"jwks": { "type": "discovery" }`, works for either.